A developer at a freight company has two requests on her desk. A dispatcher wants updates posted to a Zoom channel under his own name, and the warehouse team wants an automated helper that answers them with buttons and cards.

These are two different builds. The Zoom Team Chat skill (`build-zoom-team-chat-app`), part of the partner-built Zoom plugin in the anthropics/knowledge-work-plugins GitHub repository, offers a quick-start path for each. Path 1, the Team Chat API, is for sending messages as a user account, which fits the dispatcher. Path 2, the Chatbot API, is for building interactive chatbots with rich messages, which fits the warehouse.

The skill warns that the types are not interchangeable. The first uses User OAuth (`authorization_code`), and the second uses Client Credentials (`client_credentials`). A wrong early choice leaves auth, scopes and endpoints mismatched. Both paths therefore open with the API Selection Guide, `concepts/api-selection.md`.